Tonight a property manager's cron job will push hundreds of maintenance requests through the `ant` CLI for Claude to sort. The developer set a Bedrock region but isn't sure the calls will really go to Amazon Bedrock, and has been sending trial messages and guessing from the results.

`ant auth status` answers the question directly. Run it with the same region setting that the job uses:

```bash
ANTHROPIC_BEDROCK_REGION=us-west-2 ant auth status
```

Find the `Bedrock` row in the output and confirm that it is marked `(active)`. The check matters because the region only directs the latest `ant` to the `bedrock-runtime` endpoint when nothing overrides it. If the marker is missing, look for `ANTHROPIC_API_KEY`, `ANTHROPIC_AUTH_TOKEN`, a profile from `--profile` or `ANTHROPIC_PROFILE`, Workload Identity Federation variables, or another cloud platform's settings, and unset them.